A freelance translator on Claude's Pro plan is joining a translation bureau that will give her a company seat. She knows roughly how far one working session goes on Pro and wants to know how the new seat compares.

On the Claude Team plan, the answer depends on the seat type, and both types are measured against Pro. A Standard seat includes 1.25x the Pro plan's per-session usage allowance. A Premium seat includes 6.25x that allowance, five times what Standard gives. If Pro sessions were nearly enough for her, Standard adds a quarter more; if she ran out early and often, Premium is the one to ask for.

The session allowance isn't the only cap. Standard and Premium seats each also have a weekly usage limit that applies across all models.